So that users can dig deeper into what a cross-tool search turned up, Claude is instructed to attribute its findings to the sources they came from. It is also told to turn the hits into an actual answer, because a bare list of raw search results is not the intended output. Both instructions, synthesis and source attribution, come from the search skill in the enterprise-search plugin, which sits in Anthropic's anthropics/knowledge-work-plugins repository on GitHub.